The deployment checklist for a hotel-review summarizer lists "get the most privileged key" as a blocker for the service that will register each travel-agency customer with Anthropic. The platform engineer wants to know what that service really requires.

Registering a customer means creating a user profile, which identifies that end customer's Claude API traffic. Creating and managing user profiles doesn't take an Admin API key. The service needs an access token that meets three conditions:

- It is for the organization that serves the end customers, where the user profiles are created.
- It has the `workspace:developer` scope.
- The credential has the developer role or higher.

Workload Identity Federation is one way to obtain such a token. With it, the service can call `POST /v1/user_profiles` for each travel agency, and the blocker can be replaced with those three checks.